"API Safeguards Tools", "Crisis Helpline Support in Claude" and "Our Approach to User Safety" are three articles in the Safeguards collection of the Claude Help Center. The first documents safeguards tools for the API. The second documents crisis helpline support within Claude. The third presents the approach that Anthropic takes to user safety, and it is the first article listed in the collection.